Teams running Claude through `bedrock-mantle` (Claude in Amazon Bedrock) or Google Cloud Vertex AI cannot count on defining a tool inside a message, because the beta `inline-tools-2026-09-15` is not documented there. Changing tools by reference is documented on both, and also on the four platforms that have inline definitions: Microsoft Foundry, Claude Models on Google Cloud (Anthropic managed), Claude Platform on AWS and the Claude API. The by-reference beta is `mid-conversation-tool-changes-2026-07-01`.